**Q: Multi-replica Claude apps gateway. Safe to add the `code` key mid-upgrade? What about rollback?**

Finish the upgrade first. The `code` key, the recommended block for a policy's Claude Code settings, requires Claude Code v2.1.296 or later on the gateway server. A Claude apps gateway on an earlier version refuses to start when it finds that key, so any replica you haven't upgraded would fail to boot with the new file. Bring every replica to v2.1.296 or later, then add `code`.

Rollback runs in the reverse order: rename `code` back to the legacy `cli` key in `gateway.yaml`, and only then return to the earlier version. In both directions, rename all the blocks in one edit, because a file containing both keys also stops the gateway at boot.